**Q: In what order do the zero data retention tasks go when setting up Claude API user profiles? I figured we'd sort out workspaces first and handle paperwork last.**

Reverse that. The zero data retention (ZDR) step applies if you offer ZDR to your end customers, the customers who use Claude through your product, in promptable offerings on certain models. First accept terms that cover their traffic. After that, check which end customers are eligible and split your traffic into workspaces. Two exceptions matter. If Anthropic told you that your end customers apply to Anthropic for ZDR, you don't check them yourself. If you use Claude through a cloud platform, ask your account team whether you can offer ZDR before planning on it.